# Worked Example: What Valuation Reviewer Outputs for One Fund

Suppose a platform team has deployed the Valuation Reviewer managed-agent template from Anthropic's anthropics/financial-services repository, and a general partner (GP) has supplied a valuation package for a fund. This example traces what comes out and where each output goes.

**JSON from the package.** The GP's documents count as untrusted, and the tier that handles them is `package-reader`. It works with `Read` and `Grep` only and has no connectors. Its result comes back as length-capped, schema-validated JSON.

**A workbook for limited-partner (LP) reporting.** The `publisher` tier is the template's Write-holder, equipped with `Read`, `Write` and `Edit`. It has no connectors and does not touch the untrusted documents. The file that it produces follows this pattern, where `<fund>` stands for the fund:

```
./out/lp-pack-<fund>.xlsx
```

**A handoff for flagged companies.** Assume that some portfolio companies ("portcos" in the template's README) have been flagged and should go on to the GL Reconciler agent. The way to feed them in is to emit a `handoff_request` for `gl-reconciler`. The repository's `scripts/orchestrate.py` then routes the request.

**An approval that the agent does not provide.** Having the workbook in `./out/` does not finish the process. Under "Not guaranteed," the README states that LP reports require sign-off from IR (investor relations) and the CCO (chief compliance officer), and that this sign-off happens outside the agent.